Reading an organization's `id` and `name` is a small example of Claude Platform's Admin API. In Python, one call to the organization info endpoint returns both:

```python
organization = anthropic.Anthropic().organization.retrieve()
print(organization.id, organization.name)
```

Other Admin API endpoints in Anthropic's Python SDK sit beside it under `client.organization`. PHP code reaches them through `$client->organization`, Java and Rust code through `client.organization()`, and Go and C# code through `client.Organization`. Terminal users find them under `ant organization` in the `ant` CLI.